# Worked example: attaching a bucket with the Admin API in Python

A team using Enterprise Frontier Safeguards (EFS, in beta) has activated a Google Cloud Storage bucket for customer-owned storage. Its External Storage, Anthropic's record of that bucket, has the ID `estrg_01SDCCSbTxrXDpWc1phhtcfK`. The team wants one workspace to send Sealed Safety Data, Transcripts and Safety Cases to it.

An attach is a workspace update, `POST /v1/organizations/workspaces/{workspace_id}`. With the Python SDK:

```python
client = anthropic.Anthropic()

workspace = client.beta.organization.workspaces.update(
    "wrkspc_01AbCdEfGhJkLmNpQrStUvWx",
    inference_data_privacy={
        "safeguards_storage": {
            "type": "external",
            "external_storage_id": "estrg_01SDCCSbTxrXDpWc1phhtcfK",
        },
        "human_review": {"type": "disabled"},
    },
    betas=["efs-2026-10-01"],
)

privacy = workspace.inference_data_privacy
if privacy and privacy.safeguards_storage:
    print(f"safeguards_storage: {privacy.safeguards_storage.type}")
```

The `safeguards_storage` field corresponds to **Sealed Safety Data storage** in the Claude Console. Type `external` points it at the customer's bucket. After a successful call, the bucket's status is `active`.

The `human_review` entry is there because attaching does not switch off Anthropic Human Review on its own, so the request sets it to type `disabled`.

As written, the call covers Sealed Safety Data. To route Transcripts and Safety Cases to the bucket too, the team adds `inference_data_privacy.transcripts_storage` to this same request, with type `external` and the identical `id`. The Console label for that field is **Safety Case and Transcript storage**. Those two kinds of data are unsealed, so the team can read them.

A successful response is not the signal to start production traffic. The attach takes time to take effect, so the team first confirms that objects are arriving in the bucket and only then sends traffic it needs stored there.